Before a script modifies a Claude Enterprise group, it can check whether the group is editable at all. The `source_type` field answers that: `direct` groups were created by the enterprise itself, while `scim` groups come from the identity provider and are read-only through the Admin API. Fetching that single group by ID is the job of `GET /v1/organizations/rbac_groups/{rbac_group_id}`, which requires the `read:rbac_groups` scope. The Python SDK names the call `rbac_groups.retrieve`:

```python
import anthropic

client = anthropic.Anthropic()

group = client.beta.organization.rbac_groups.retrieve(
    "rbac_group_01UvWxYzAbCdEfGhIjKlMn"
)

if group.source_type == "scim":
    print(f"{group.name} ({group.id}) is managed by the identity provider")
```